**On-call runbook: alert "large requests after first call" (Claude API message threads)**

**What the alert means.** Our service uses message threads, so each call after a conversation's first (a continue) should upload only new messages. The alert fires when later calls carry large request bodies.

**Why it is built on bytes.** When a continue can't go on, the entire conversation is uploaded again, and that is slower than having no thread. An SDK helper may do the resend or drop the thread with no error reaching application code, so error dashboards can stay clean. Counting large requests from request bytes exposes the failure.

**Steps.**

1. Capture a request as it leaves the client and look for `thread`. SDK helpers and tool runners can add the field themselves, so the code alone does not show whether it is sent.
2. Start a fresh conversation and read the byte size of its second request. That size shows whether the API accepted `thread`.
3. Review recent deployments for anything that sends one call twice. Hedged requests (duplicates raced against each other) and client retries both clash with a thread.
4. Assess user impact from time to first token (TTFT) over the calls after each conversation's first. Leave failed continues and retries in the figure.
5. Put request bytes per call and the count of large requests next to the TTFT number. Seconds depend on traffic load, time of day and the network, while bytes vary far less and give the steadier signal.

**Closing the alert.** Record the TTFT, the bytes per call and the large-request count from before and after the fix in the ticket.